`target_email` is an optional, nullable field on the `role_assignment_granted` and `role_assignment_revoked` activities in the Claude Compliance API feed (`GET /v1/compliance/activities`). It holds the email address of the person who received or held the role in two cases: the person is an invitee identified by email address, or the person has an account outside the organization. For members and for groups, the field is absent or null.